Thirteen Claude models, spread over five families, let an application append an operator instruction to the `messages[]` array once a conversation has begun. Four are Opus models (Claude Opus 4.8, 5, 5.5, 5.6), three are Fable models (Claude Fable 5, 5.1, 5.2) and three are Mythos models (Claude Mythos 5, 5.1, 5.2). Claude Sonnet 5.5, Claude Sonnet 5.6 and Claude Haiku 5.5 complete the set, while Claude Sonnet 5 is outside it. The platform must support it as well. This Claude API feature is the mid-conversation system message, sent with `role: "system"`.